Doing nothing is a decision for Claude Enterprise admins: with no action from them, unified Claude, which combines chat and Cowork, switches on by default. The general availability email states the default-on date and the cutoff, and the rollout schedule is worked out backward from those. When the security review won't be complete by then, an admin opens Organization settings > Capabilities and chooses Keep disabled.